**Probe SDK Diagnostics Before a Zoom Session Starts**

The Zoom plugin is a partner-built Claude plugin for planning, building and debugging Zoom integrations, kept in Anthropic's knowledge-work-plugins GitHub repository. Its probe-sdk skill describes five high-level scenarios for the Zoom Probe SDK, which runs diagnostics covering matters such as media permissions, capabilities and network quality. The five are a meeting pre-join readiness gate, a video session quality predictor, support/triage diagnostic capture, managed device certification, and incident response validation. The first two directly shape what a user experiences in a Zoom session, and each pairs Probe with a different Zoom SDK.

The "Meeting Pre-Join Readiness Gate" works with the Meeting SDK. An app runs Probe diagnostics first and shows the Meeting SDK join button only afterward. Failures are then sorted into two classes. Severe failures block the join, and the skill names two of them: no media permissions and a fatal network score. Recoverable failures are handled differently, because the app shows guidance and offers a path to retry.

The "Video Session Quality Predictor" works with the Video SDK. Here Probe results are paired with the user experience of a Video SDK session. Capability checks decide the default video quality and the renderer path. When network quality is poor, the app falls back to an audio-first profile.

Network results therefore lead to different actions in the two scenarios. In the readiness gate, a fatal network score stops the user from joining the meeting. In the quality predictor, poor network quality changes the session's profile to audio-first.